**Connecting Claude Tag to Datadog, Amazon and Google Cloud monitoring services**

An admin creating a new Datadog connection for Claude Tag should expect it to reach only Datadog's read and query API routes, a limit introduced on September 17, 2026 with Claude Code 2.1.275. That release covered the Datadog sites US3, AP1, AP2 and US1-FED with presets. On the Amazon side it added Amazon CloudWatch, CloudWatch Logs and Amazon SNS, and on the Google side, Google Cloud Monitoring and Cloud Logging. Those five presets were placed in Claude Tag admin settings, on an access bundle's Credentials tab.